Claude Opus 3 stopped serving requests on January 5, 2026, the date of its retirement. Since then, any call that names `claude-3-opus-20240229` has returned an error. Anthropic pointed developers to Claude Opus 4.5, citing significantly improved intelligence at a third of the cost. One exception was offered: researchers could request ongoing access to Opus 3 on the API through the External Researcher Access Program.